Months ago, a newsroom created a fact-gathering agent on Claude Managed Agents and never chose where its model requests should be served. An administrator now plans to change the workspace's default geography. The developer wonders whether the old agent keeps whatever default existed on the day it was created.

It does not. When `inference_geo` is unset on an agent, each model request follows the workspace's default inference geo at the time that request is served. The default is therefore the current one, and requests served after the administrator's change follow the new value.

If the newsroom wants the agent to track the workspace default, nothing needs editing. If it wants a fixed geography, it sets a pin inside the agent's `model` object, using `"us"` or `"global"`:

```json
{"id": "claude-opus-5-6", "inference_geo": "us"}
```

The pinned value must be in the workspace's `allowed_inference_geos` allowlist, and the model must support geographic inference pinning.